**The `system` parameter belongs to a thinking block's prefix**

`system`, the system prompt of a Claude API request, is part of the content that preserved thinking checks in front of each thinking block. Introduce it midway and the prefix of every earlier block changes. Take a three-turn `claude-opus-5-6` session that sends the `thinking-binding-controls-2026-08-01` beta header and `prefix_mismatch_behavior: "drop_block"`, and that passes `system="Answer briefly."` on the last request only. Its third response reports:

```text
thinking_dropped messages.1.content.0 prefix_binding_mismatch
thinking_dropped messages.3.content.0 prefix_binding_mismatch
```

Fewer lines are possible, since adaptive thinking lets `claude-opus-5-6` skip thinking on a turn.